**Q: Odd one: my bare screenshots never show tab context to Claude, except one where a file finished downloading. Why was that one different?**

The browser use tool (`browser_toolset_20260801`) attaches its Tab Context footer, the API-rendered list of open tabs, to a result's text. An image-only `screenshot` result has no `text` block, so nothing is rendered or remembered from its `browser_state` block. The context turns up on the next result carrying both text and that block.

Your exception reported a download event. The API writes download lines as a text block when the result has none, and the footer then follows them as it would on any result with text. To get a tab change to Claude on an ordinary screenshot result, add a short text block such as `Screenshot captured.` beside the image.